**Migrated scheduled tasks that start in Auto mode without asking**

After Claude Desktop moves to the Enterprise Admin Console, a scheduled task that was turned on and migrates on **Auto** begins in Auto mode at its next scheduled time, with no prompt to the user. Preventing this has a cost, since the fix removes Auto mode from all sessions and tasks, not just migrated ones. The fix must be applied before users sign in: turn off **Allow Auto mode** (`autoModeEnabled`) on the **Capabilities** page, and also in every permission policy that turns it on.